**Legible and Bounded: The CISO's Role in Agentic AI**

"Zero risk isn't the job: a CISO's guide to agentic AI" was written by Jason Clinton, Anthropic's Deputy CISO (chief information security officer). It sets out what his team learned while adopting agentic AI and the risk assessment framework they developed for building and deploying agents securely.

Clinton begins from the two simple answers a security leader can give when asked to approve an agent, and he rejects both. A "no" produces shadow adoption, which has zero telemetry and generally no off switch. A "yes" without controls produces incidents, and he warns that a company's first serious agent incident will set its AI program back. Oversight matters in both cases, because in his view the most likely threat vector for agentic systems at many organizations is a data leak that happens when personal agents connect disparate systems with insufficient oversight.

His alternative redefines the job. In the age of agentic AI, a CISO is not responsible for achieving zero risk. The responsibility is to make agentic risk legible and bounded, so that security leaders can deliberately accept the risk they are able to manage and the business moves on their terms instead of around them.

The guide turns this aim into action through the principle of least agency: grant the narrowest capability that still completes the task. Anthropic's Zero Trust for AI Agents white paper covers the idea further. Anthropic's default posture is admin-paced rollout, in which a small group is enabled first, the telemetry is watched, and access is then expanded.